A `404` from a Slack channel setup request in the Claude Tag API can point to the environment setting. If the message is "settings.environment_id: names no environment the organization can use" and the channel was newly set up, the channel remains set up but has stored nothing. Fix the environment value, and then apply it by changing the channel's settings or by repeating setup. The error code for this case is `slack_channel_set_up_environment_not_found`. Only Claude Enterprise organizations have access to this beta API.